Which ID does a user message go to in Claude Managed Agents (beta), the agent's or the session's? It goes to the session's. The Anthropic Go SDK models the message as an event posted to a session, so the code passes `session.ID` to `client.Beta.Sessions.Events.Send` and marks the event as a user message by filling in the `OfUserMessage` variant of `anthropic.BetaManagedAgentsEventParamsUnion`.

```go
_, err = client.Beta.Sessions.Events.Send(ctx, session.ID, anthropic.BetaSessionEventSendParams{
    Events: []anthropic.BetaManagedAgentsEventParamsUnion{{
        OfUserMessage: &anthropic.BetaManagedAgentsUserMessageEventParams{
            Content: []anthropic.BetaManagedAgentsUserMessageEventParamsContentUnion{{
                OfText: &anthropic.BetaManagedAgentsTextBlockParam{Text: "List the failing tests"},
            }},
        },
    }},
})
```